Watching a tool call's arguments take shape on screen is possible because a Claude API stream delivers them as fragments. With the Anthropic Ruby SDK, start from a new stream, named `stream` here, that `client.messages.stream` created with `tools:`. Its event loop mixes raw events with helper events, so a filter is needed to pick out those that carry tool input. Each matching event exposes its piece as `partial_json`, and the class to filter on is `Anthropic::Streaming::InputJsonEvent`.

```ruby
stream.each do |event|
  next unless event.is_a?(Anthropic::Streaming::InputJsonEvent)
  print(event.partial_json)
end
```